**Why graph queries set `max_tokens` to 4096**

Adaptive thinking can come ahead of the answer, so a graph question sent to `claude-sonnet-5-5` needs a token limit with space for both. The Claude Cookbook's knowledge graph guide uses 4096 for that reason when it queries the graph through the Anthropic Python SDK. The request carries a single message with role `user`, whose content is the question alone or the question plus graph triples. The model ID is stored as `SYNTHESIS_MODEL`, and the call lives in the notebook's `ask()` function.

```python
SYNTHESIS_MODEL = "claude-sonnet-5-5"

response = client.messages.create(
    model=SYNTHESIS_MODEL,
    max_tokens=4096,  # leaves room for adaptive thinking before the answer
    messages=[{"role": "user", "content": prompt}],
)
```